A 400 error is a possible result of sending the Claude API a `tools` array in which nothing is loaded up front. Waiting until the second turn to add a regular tool is no way out on preserved-thinking models such as Claude Fable 5.2, because only deferred tools are safe to append once reasoning has been signed against the tool set. So any conversation that might call tools at some point starts with one or more tools that omit `defer_loading: true`.